**Our old type stubs import `AsyncTransport` and `ProxiesDict` from `anthropic._types`. What do I annotate with on Python SDK 1.x?**

Both names were removed from `anthropic._types` in `anthropic` 1.x, along with the top-level re-exports `anthropic.Transport` and `anthropic.ProxiesTypes`. The replacements come from `httpx2`, the fork of `httpx` that 1.x uses as its HTTP layer. For transports, use `httpx2.BaseTransport` or `httpx2.AsyncBaseTransport`. For proxies, use `httpx2.Proxy` or a proxy URL string.

```python
import httpx2

sync_transport: httpx2.BaseTransport
async_transport: httpx2.AsyncBaseTransport
proxy: httpx2.Proxy
```

Since your code now imports `httpx2` directly, add it to your declared dependencies as `httpx2>=2.0`, even though it also arrives transitively with `anthropic`.